**Q: How does the Meeting Prep Agent in anthropics/financial-services deal with material that comes from outside, like files a client sends over or incoming email?**

It treats that material as untrusted. The Meeting Prep Agent managed-agent template classes both client-provided documents and inbound emails as untrusted input and splits the work across three tiers: `profiler`, `news-reader` and `pack-writer`. Of the three, only `news-reader` touches untrusted documents, and it is limited to the `Read` and `Grep` tools with no connectors. The `profiler` tier holds the CRM and CapIQ (read-only) connectors but does not touch untrusted documents. The `pack-writer` tier holds the `Write` tool, builds the briefing pack and never opens client-provided content directly.